**Q: Someone wants to build an artifact that records audio. Can artifacts in Claude Desktop on 3P use a mic or camera, and where does the recording go?**

They can when `artifactsDeviceAccessEnabled` allows it. This boolean managed-configuration key, "Allow artifacts to use devices," is available since version 20.3155.0. It lets artifacts ask each person for camera or microphone access. In a browser, an artifact can also ask for motion access. On a device, the key covers live artifacts (interactive pages saved on the computer), which can use the camera and microphone.

As for the recording, an artifact has three options for what it captures. It can save it, send it to Claude, or send it to other people who have the artifact open.